Three pieces of information let a model judge whether one case of a Claude eval is flawed: what the case asks, what the reference answer is, and how the grader reaches pass or fail. The reviewing model is told to hold back unless it is reasonably confident, and to mark every listed issue yes or no.

```
For each issue answer yes/no with a one-line reason if yes:
```

In the per-case LLM auditor prompt, those inputs appear as PROMPT (`{prompt}`), REFERENCE ANSWER (`{gold}`) and GRADER BEHAVIOUR (`{grader_description}`).